**Why did MCP tasks go in the data layer and not the transport?**

SEP-1686, the Model Context Protocol proposal created 2025-10-20, wanted the same semantics whichever transport you pick. Proposals for sHTTP could adjust stream management and retry semantics, but stdio has no equivalent extension points. A transport-based fix would have forced implementers to solve the same problems differently for each transport. Data-layer operations behave consistently across all of them.

There was a second argument. Fetching a result more than once, specifying how long it is retained, and handling cleanup are all independent of how the underlying messages get delivered, so transport improvements alone can't provide them. SEP-1686 is preserved as a historical record of the experimental tasks design.